The `tools` list in the Claude Cookbook's Pydantic tool use recipe (April 12, 2024) holds client-side tool definitions, which describe tools that the developer's code runs. Each is a Python dictionary with `name`, `description` and `input_schema`, and the schema has `type`, `properties` and `required`. The list goes to `client.messages.create` in the Anthropic Python SDK. This shortened version keeps one property:

```python
from anthropic import Anthropic

client = Anthropic()
MODEL_NAME = "claude-opus-5-5"

tools = [
    {
        "name": "save_note",
        "description": "A tool that saves a note with the author and metadata.",
        "input_schema": {
            "type": "object",
            "properties": {
                "note": {"type": "string", "description": "The content of the note to be saved."},
            },
            "required": ["note"],
        },
    }
]

messages = [{"role": "user", "content": "Save a note: Remember to buy milk and eggs."}]
message = client.messages.create(
    model=MODEL_NAME, max_tokens=4096, tools=tools, messages=messages
)
```